**Troubleshooting a sales report generated in Claude.ai**

These entries apply after Claude in Claude.ai has produced a sales report from a connected CRM such as HubSpot.

**The document looks too plain for an executive audience.**
Give explicit design instructions. Use the phrase "sophisticated formatting" or "professional design" and ask for visual hierarchy, strategic color accents and proper whitespace. Concrete details can go in the prompt as well: serif fonts, tight spacing, charts embedded as PNGs. You can add "Opt out of using your default styles."

**I want charts that I can change myself.**
Request a companion spreadsheet alongside the report. It can hold editable charts and visualizations that refer to the document's data.

**The report shows that win rates or pipeline moved, but I want to know more about why.**
The explanation may sit outside the CRM. Add connectors (links that give Claude access to your tools) for the places where you keep market research or track initiatives. With Google Drive connected, Claude can bring in competitive intelligence as it examines win rates. With Asana connected, it can compare milestones against pipeline velocity to reveal the effect of product launches on sales momentum.

**One segment deserves more detail than the report gives it.**
Ask for a dedicated analysis document on that segment. For Enterprise, that could cover performance per rep, the industries or company sizes that convert best, and the characteristics of the highest-value wins.

**I read the report but am not sure I could defend it.**
Have Claude question you on the findings the way a manager would. Ask it to go beyond the figures to the trends, what drives them and why they matter.